A message starting `Your API key can delete this kind of`, on a 403 that has no error code, is a Claude Compliance API response to deleting a project in the new projects experience or one of its files. The key is able to delete only in its own organization, and that organization does not hold the project. Repeat the request with a key that covers only the project's organization. Bear in mind that this response can also appear after an earlier call already deleted the project.